`ir_swap` prices interest rate swaps on the LFA MCP Server, the LSEG (London Stock Exchange Group) analytics server used by the LSEG Financial Analytics Plugin. Pricing happens in two phases. First the tool lists swap templates by currency or index, and then it prices swaps at specified tenors. It returns par rates, DV01 (sensitivity to a one-basis-point rate move) and NPV (net present value).